**Setting `output_config.effort` to `high` for Claude Opus 5.6**

`output_config.effort` (Java and PHP: `outputConfig.effort`; C# and Go: `OutputConfig.Effort`) chooses a Messages API request's effort level. Omit it on Claude Opus 5.6 and the request runs at `medium`. Claude Opus 5, 4.8, 4.7, 4.6 and 4.5, Claude Sonnet 5.5 and Claude Sonnet 5 default to `high`, one level up. This request keeps that level:

```json
{
  "model": "claude-opus-5-6",
  "max_tokens": 4096,
  "output_config": { "effort": "high" },
  "messages": [{ "role": "user", "content": "..." }]
}
```

Testing several levels is an alternative.